The lead engineer of a recipe-planning app hands a new teammate the job of putting a workspace under the company's own encryption key. The teammate asks what access he needs before he blocks out an afternoon for it.

On Claude Platform on AWS, this is a customer-managed encryption keys (CMEK) setup, and three of its prerequisites concern the organization and his standing in it. CMEK must be turned on for the organization. He must hold the **Admin** role in the Claude Console. He must also be able to create AWS KMS keys and set key policies, which means `kms:CreateKey` and `kms:PutKeyPolicy`, in the AWS account that hosts the organization. Those KMS permissions in some other AWS account don't meet the requirement, because the hosting account is the one named.